**Google Cloud project ID or project number for the Enterprise Frontier Safeguards form? And do I list Azure too?**

Give project numbers for Google Cloud. Azure belongs on the list as well: the application for Enterprise Frontier Safeguards (EFS, in beta) collects the IDs of your other Claude organizations, AWS accounts, Google Cloud projects and Azure subscriptions that use Claude. Your cloud admins should have these.

Your product team has its own set of answers to prepare for the Verification Portal, where you apply. The application asks whether people outside your company use a product you built on Claude and whether those people can prompt the model. It also wants a link to the product with a short description.